At its final checkpoint, the canva-creator skill (Anthropic's small-business plugin) renders the campaign as an HTML artifact that sits alongside the text summary and never replaces it. The artifact shows the posting calendar as a table. Each row has a per-channel status pill reading scheduled, drafted or handoff, and a staged-post panel holding the approved caption or email copy and its export PNG link.